**Q: Where does ip-legal store my practice areas, and what shows up for the ones I didn't pick?**

The cold-start-interview skill of the ip-legal plugin, in Anthropic's claude-for-legal repository, records your selected IP areas in the practice profile, the file at `~/.claude/plugins/config/claude-for-legal/ip-legal/CLAUDE.md`. They go in the `## IP practice profile` section under `Practice area mix:`. As for unpicked areas, the skill gives an example: a practice that picks "Patents (prosecution)" and nothing else gets a patent-prosecution practice profile with an explicit "N/A" on the other areas. It does not get a generic profile with placeholders in every section.